`oauth_scope` is a string field of the `platform_federation_rule_created` activity, which the Claude API's `GET /v1/compliance/activities` returns when an OIDC federation rule is created. It lists, separated by spaces, the OAuth scopes carried by tokens minted through the rule, for example "workspace:inference" or "org:admin". The field is empty when `target_type`, which says what the rule authenticates as, is "oauth_app", because such a rule issues no tokens.